For a drug, the FDA Pre-Submission meeting is a Pre-IND; for a medical device, it is a Q-Submission. That pairing comes from the clinical-trial-protocol skill in the anthropics/healthcare repository on GitHub, which covers both kinds of intervention. In its list of what is required before proceeding with a clinical study, the skill writes the item as "FDA Pre-Submission meeting (Q-Submission for devices, Pre-IND for drugs)".